A mobile-game studio runs its dialogue-writing tool, build jobs, and analytics scripts under one token issuer. To avoid fiddling, an engineer suggests a loose rule that lets any of them through.

That is risky for a Linked billing app, the beta setup in which partner studios pay for Claude usage through their own Claude organization. `auth.claude.com`, Anthropic's authorization server, accepts any token from the app's identity provider that satisfies the match settings. Under a loose rule, a token issued to a build job would count as proof that a request came from the app.

On the **Client authentication** tab in the Claude Console, the engineer sets a **Subject pattern** that is matched against the token's `sub` claim, or sets claim conditions under **Advanced match options**. Either should be as narrow as the dialogue tool's back end allows.